**One elicitation model for every deployment type**

Moving an MCP (Model Context Protocol) server from one process to many, or back, gets harder when each deployment type has its own way of writing tools. Developers would also face more complexity with two styles to learn and pick from. These concerns ruled out a design in which single-process servers kept `await` semantics for elicitation (asking the client for input mid-call) while multi-process servers used a different model. The decision is recorded in SEP-2322, the Multi Round-Trip Requests proposal created on 2026-02-03.